**Tool runners and environment workers: update before adding a policy**

Tool runners and environment workers in older SDK versions can run custom tool calls that were denied in Claude Managed Agents (beta). Update to the latest SDK version before you set a permission policy on a custom tool. Your own code needs the same attention, because your application is what executes custom tools. If it does not act on each call's outcome, it can run denied calls as well as calls that are still waiting for approval.